Jaz Accounting is a plugin listed in the Claude marketplace at claude.com/marketplace/plugins/jaz-accounting. Its page carries the tagline "Fastest way to manage money" and an "Add to Claude" link. The listing names the intended audience in its opening sentence, describing the plugin as "Built for accountants, finance teams, and the businesses they serve." The tagline and the audience statement are both the listing's own description of Jaz Accounting.